**Q: My shell config exports `ANTHROPIC_API_KEY` for other tools and I don't want to unset it. Can I still make the `ant` CLI use a signed-in profile?**

Yes, pass the `--profile` flag:

```bash
ant --profile other-ws models list
```

In the latest version of `ant`, API requests made with `--profile` ignore both `ANTHROPIC_API_KEY` and `ANTHROPIC_AUTH_TOKEN`. They also drop any `Authorization` or `X-Api-Key` line found in `ANTHROPIC_CUSTOM_HEADERS`. These rules apply unless you pipe a key or token to the command.

The `ANTHROPIC_PROFILE` environment variable won't do the job here, because a key or token variable in the environment takes precedence over a profile named that way.